# Design Note: One Helper for Computer and Text Editor Definitions

An application on the beta Claude Messages API (`POST /v1/messages`) builds definitions for three tool versions: the computer use tool `computer_20251124` and the text editors `text_editor_20250124` and `text_editor_20250429`. This note records how the Python helper divides their fields.

**Shared options.** All three accept `allowed_callers`, `cache_control`, `defer_loading` (boolean), `input_examples` (array of maps) and `strict` (boolean), each optional. For the two editors that is the full optional list, alongside the required `type` and `name`. The computer tool adds `display_number` (number or null) and `enable_zoom`.

**Caller values.** `allowed_callers` draws on one set of four strings for all three versions, so a single check covers them.

**Names come from a table.** The editor's `name` differs by version: `text_editor_20250124` is `str_replace_editor`, whereas `text_editor_20250429` and `text_editor_20250728` are both `str_replace_based_edit_tool`.

```python
NAMES = {
    "computer_20251124": "computer",
    "text_editor_20250124": "str_replace_editor",
    "text_editor_20250429": "str_replace_based_edit_tool",
}
CALLERS = {
    "direct",
    "code_execution_20250825",
    "code_execution_20260120",
    "code_execution_20260521",
}

def tool_definition(tool_type, **fields):
    unknown = set(fields.get("allowed_callers", [])) - CALLERS
    if unknown:
        raise ValueError(f"unknown callers: {unknown}")
    return {"type": tool_type, "name": NAMES[tool_type], **fields}

editor = tool_definition("text_editor_20250429", strict=True)
computer = tool_definition(
    "computer_20251124",
    display_width_px=1280,
    display_height_px=800,
)
```

The computer call passes its two required display numbers as keyword arguments.

**Dispatch reuses the table.** With `text_editor_20250429`, the model calls the tool as `str_replace_based_edit_tool`, and `tool_use` blocks (the blocks that carry tool calls) show that name. The code that routes those blocks reads from `NAMES` too, which keeps definition and routing on the same string.